**Comparing people, service accounts, and keys in one ranking (Python)**

Human users, service accounts, and API keys can all be ranked together by how many Claude requests they made, because a single dimension covers each kind of identity. That dimension is `actor` in the Usage and Cost Analytics API (beta). The Python call below covers one week and sorts by request count in place of the default `total_tokens`. Rows arrive 25 per page, and iteration continues through all pages.

```python
import anthropic

client = anthropic.Anthropic()

for row in client.beta.organization.analytics.usage.list(
    starting_at="2026-09-01T00:00:00Z",
    ending_at="2026-09-08T00:00:00Z",
    group_by=["actor"],
    order_by="requests",
    limit=25,
):
    print(row.group.actor, row.usage.requests)
```